After managed settings and plugin hooks finish loading, a Claude Code session in `bypassPermissions` mode can run critical-path `rm` and `rmdir` commands without asking, provided `CLAUDE_CODE_EVEN_MORE_DANGEROUSLY_SKIP_PERMISSIONS=1` was set at launch on v2.1.311 or later. Claude Code announces this state at startup with a line containing `is set, so dangerous rm commands can run without a prompt`. In that state `rm -rf ~` can execute unasked, which is acceptable only in an isolated environment you can afford to lose.